**Assigning work on the phone, collecting it on the computer**

A single ongoing conversation with Claude, reachable from either a phone or a desktop, let a user send a task from the phone, turn to something else and then find the completed work on the computer. Anthropic shipped this in Claude Cowork one week ahead of its computer use announcement, and it had reached Claude Code by then as well. The feature was named Dispatch; Anthropic has since retired it in Claude Cowork.